The triage board is an HTML artifact that the lead-triage skill in Anthropic's small-business plugin tells Claude to build after its short chat answer, never instead of it. It uses the house artifact style in `../../shared/artifact-style.md`. The board is a ranked table with each lead's composite score in mono, an urgency status pill per row (good / warn / critical) and a talking-points line under each lead. If the flat-score path fired, meaning the highest and lowest scores differed by less than 10 points, the page says so and the pill colors drop to neutral.